Everyone in Noor's Model Context Protocol (MCP) Interest Group assumed that someone else was writing the group's founding document. Noor, a technical writer who attended regularly, also guessed that a discussion-only group could simply approve its own text, since it makes no binding decisions.

SEP-2149, created 2025-01-15 and now Final, assigned both jobs for the transition of groups that existed at its acceptance. Drafting the charter, which documents a group's mission, scope, leadership and work, was the responsibility of the Leads (in Working Groups) or Facilitators (in Interest Groups). Review and approval belonged to the Core Maintainers, a role on the MCP contributor ladder, and this covered both Working Group and Interest Group charters.

In Noor's case, the group's Facilitators owned the draft, and the Core Maintainers were the ones to review and approve it. The charter was due within 8 weeks of the SEP's acceptance.